`--client-secret` is passed with no value in the command that adds Asana's V2 MCP server to Claude Code. According to the Asana plugin README, leaving the flag bare makes Claude Code prompt for the secret and store it securely in the operating system's keychain, never on disk.

```bash
claude mcp add --transport http \
  --client-id YOUR_CLIENT_ID --client-secret \
  --callback-port 8080 \
  asana https://mcp.asana.com/v2/mcp
```